**Review comments on a draft checklist for ending a Kubernetes restore**

A teammate proposed these final steps for restoring a database backup of self-hosted Claude Managed Agents. The cluster has two environments, and the deployment uses the Files API.

```text
1. helm upgrade cma kubernetes/chart --namespace cma -f cma-values.yaml --wait
2. Start the workers that we stopped
3. Start clients
4. Done
```

**Steps 1 and 2 are in the wrong order.** Stopped workers start first, and the sandboxes follow.

**Step 1 covers one environment.** The sandbox chart, `kubernetes/chart`, is deployed once per environment, each time with that environment's Helm release name, namespace and sandbox values file. Please add the second run, state that both run from the old archive's top directory, and note that the deployment restarts the dispatcher.

**Step 1 needs a warning.** It permanently deletes the `/workspace` files of sessions created since the backup, so those files must be copied earlier. The Docker Compose equivalent, `docker compose up --build -d` in the first terminal, has the same effect.

**Step 3 has no test before it.** Start a session and ask the agent to run a command. Clients return only if it runs. If it doesn't, they stay stopped while we troubleshoot.

**Step 4 hides three tasks:**

- Check when idle cleanup can safely go back on.
- If we paused scheduled deployments, ask their creators to unpause those that they still want.
- Run `cma-server files audit`, following the documentation in the new release's archive, to list the Files API files whose contents are gone. A deployment without the Files API skips this task.